**Why Anthropic held Code with Claude: Extended San Francisco**

Code with Claude is an Anthropic event designed for software developers, engineers and technical leaders who are building with AI. Its sessions are tailored to different levels of experience, so it addresses both people who are just getting started with Claude and people who have been building with it for some time.

Demand to attend Code with Claude in person far exceeded Anthropic's expectations. To give more people access to the event experience, the company added a second day, called Code with Claude: Extended San Francisco. It was dated May 7, 2026, and located in San Francisco, CA.

The second day had a narrower audience than the main event. Extended was held just for independent developers and early-stage founders, and its program had three kinds of content: founder stories, builder deep-dives, and laptops-open workshops from Anthropic's Applied AI team.

Anthropic summed up the division of labor between the two San Francisco events in two sentences: "Code with Claude is where you hear what's new. Extended is where you see it in the wild." By that description, the main event was the place to learn about new things, while the May 7 event was the place to see them in use.